**Q: My agent executes any tool call that it finds in a response. Are there cases where that's wrong once responses can pause and resume?**

Yes. With Resumable Messages (beta header `resumption-2026-10-08`), two kinds of response have tool calls that your application must never run:

1. **A refused response**, where `stop_reason` is `refusal`. Skip its tool calls and follow the handling for a refusal.
2. **A response with `schema_enforcement_failed`**, which is rare. Skip its tool calls and also discard the response, so that its `content` doesn't join the turn's `assistant` message.

Your dispatcher should therefore check how the response stopped before it scans for `tool_use` blocks. A paused response with an `available` token is a separate situation: while resuming, you send a complete `tool_use` block back without a `tool_result`.